**Q: I keep a text file of long prompts and paste them into Claude Code over and over. Is there a way to save them as shortcuts?**

Turn them into custom slash commands. In Claude Code, you create one by adding a `.md` file that holds the prompt to `.claude/commands`. After that, you run the command instead of copying and pasting the long prompt every time.

A project that uses Git worktrees for parallel work might have two:

```
.claude/commands/create_worktree.md
.claude/commands/merge_worktree.md
```

The first holds the prompt for creating a worktree and is run as `/project:create_worktree feature_a`. The second holds the prompt for merging one. A command file can also include `$ARGUMENTS`, which is replaced with whatever you pass to the command.